A client should not assume that a reply always follows immediately when background multi-agent work wraps up in Claude Managed Agents (beta). Ordinarily the session's agent is given a turn to read the outcome, after which it either responds to you or launches further work the same way. There are cases, though, where this turn is delayed or never arrives. What prompts the turn is the end of a workflow run, one execution of an agent-written program.